Prompt cache reads on Claude Mythos 5 are billed at 10% of the base input price, which is $1 per million tokens against $10 input. That percentage is specific to the model. Claude Mythos 5.2, Claude Mythos 5.1, Claude Fable 5.2 and Claude Fable 5.1 charge 2.5% of base input, and Claude Opus 5.6, Claude Opus 5.5, Claude Sonnet 5.6 and Claude Sonnet 5.5 charge 5%.